**Decision guide: which Ultralytics YOLO skill fits the request?**

The Ultralytics YOLO plugin for Claude contains eight agent skills, each with a description of when to use it. By name they are yolo-tuning, yolo-training, yolo-models, yolo-inference, yolo-export, yolo-datasets, yolo and platform-cli. The questions below sort requests among four of them.

**Is the request about a dataset?** Choose yolo-datasets. It is the skill for datasets held in Ultralytics Platform or used with local YOLO, whether the job is uploading, annotating, building, converting, analyzing or debugging them. Dataset management in Platform and Smart and Batch Annotation are part of it.

**Should a model be improved or compared?** That points to yolo-tuning, which applies to improving or comparing Ultralytics YOLO models in Platform or code. Hyperparameter search, meaning a search over training settings, and autotraining belong here too, along with Platform experiment comparison and a systematic improvement playbook.

**Does the model need to be exported or deployed?** The match is yolo-export. It covers the Platform Export tab, the `yolo export` command and the `model.export()` call. A request that mentions ONNX, TensorRT, CoreML, Core AI, OpenVINO, LiteRT or NCNN names one of its formats.

**Does the request simply involve Ultralytics in some way?** The general yolo skill is described as being for any task that involves Ultralytics Platform, the `ultralytics` Python package, the `yolo` command-line interface or YOLO model weights in `.pt` files. Its list of activities includes dataset annotation, training, validation, prediction, tracking, export and deployment, so on annotation and export its scope overlaps with yolo-datasets and yolo-export.